Kofi administers Linux servers and writes his tooling on a MacBook. He wants to experiment with a Python program that finds and repairs bugs by itself, using only the familiar Python installer and no additional package manager.

The Python Claude Agent SDK, Anthropic's kit for building autonomous agents, installs with pip. On macOS or Linux the procedure is identical, so the same three lines work on his laptop and on his servers, provided Python 3.10 or later is present:

```bash
python3 -m venv .venv
source .venv/bin/activate
pip install claude-agent-sdk
```

The first line creates a virtual environment named `.venv`, the second activates it, and the third installs the `claude-agent-sdk` package into it. The order matters: create, activate, then install. Windows uses different commands for the first two steps, so Kofi's colleagues on that system shouldn't copy these lines unchanged.